Some teams want the API, not their own code, to retry a request after Claude Opus 5.6 declines it. On a supported platform they have two choices: name permitted models in a list, or let the refusal category select the model by passing `"default"`. The second choice can end without a retry, since the refusal stands when its category has no default model. Both values go in `fallbacks` (C# and Go: `Fallbacks`), alongside the beta header `server-side-fallback-2026-07-01`. This beta feature is called server-side fallback.